**Question:** What does a new cloud platform client in the Anthropic C# SDK have to get right?

**Answer:** The SDK's contributor guide names four things that the Bedrock, Vertex, Foundry, AWS and Google Cloud clients do, and says a new platform client needs all four:

1. Null out the base client's environment-resolved `ApiKey` and `AuthToken`, so those first-party credentials never reach a third-party host.
2. Keep the scheme, host and port (`Uri.Authority`) when rewriting URLs.
3. Honour `ClientOptions`, meaning timeout, retries and headers, rather than `HttpClient` defaults.
4. Use the header and scheme casing that the provider expects.